**Targeting one tool, several tools, or a whole MCP server**

To catch all the tools of a single MCP server in a Claude Code mod, a `tool.call` hook filters by pattern: `{ tool: /^mcp__github__/ }` accepts every tool name that begins with `mcp__github__`. For a short list of tools, an array does the job, so `{ tool: ['Edit', 'Write'] }` accepts either one. For exactly one tool, a plain value such as `{ tool: 'Bash' }` is enough. Regular expression, array and single value are the three forms allowed for a field in a matcher, the filter object that `on` takes as its second argument.

```javascript
on('tool.call', { tool: /^mcp__github__/ }, async ($, e, next) => {
  return next(e)
})
```